**Catching every built-in tool result in a Bedrock session**

To collect the results of built-in tool calls from a Managed Agents session on Amazon Bedrock, client code has to check for two event types rather than one. In the beta API, List Events and Stream Events can each deliver such a result under either name. A handler that watches for only one of them can miss results, so it should accept `agent.tool_result` events as well as `user.tool_result` events.